Editing or rebuilding thinking blocks in a tool loop makes the Claude API reply with a 400 error. These blocks carry Claude's reasoning and need to travel back exactly as they arrived. A Python agent avoids the error by putting the response into the history whole, ahead of the list of tool results (`results` below):

```python
messages.append({"role": "assistant", "content": response.content})
messages.append({"role": "user", "content": results})
```

The value that preserves the thinking is `response.content`, passed along untouched as the assistant message.